**Question:** Is `allowed_callers` a single string? And what values go in it for web search or the advisor?

**Answer:** It is an optional array, not a single string. On the web search, web fetch and advisor tools in Claude's beta Messages API, each entry must be one of four values: `"direct"`, `"code_execution_20250825"`, `"code_execution_20260120"` or `"code_execution_20260521"`.

```json
{
  "type": "web_search_20260318",
  "name": "web_search",
  "allowed_callers": ["direct", "code_execution_20260521"]
}
```

The same four values apply to every version of these tools, including `web_search_20250305`, `web_fetch_20250910`, `web_fetch_20260309` and `advisor_20260301`. The three code execution values each include a date suffix, so a bare `"code_execution"` is not among the options. Because the field is optional, a tool definition can also leave it out.